**Q: I need to move our Slack workspace to a different Claude organization. Revoking the Claude Tag pairing just unlinks it, right? Everything comes back once we pair again?**

No. Revoking the pairing, which is the link between a Slack workspace and a Claude organization, deletes that workspace's Claude data. The deletion includes Claude's memory, the channel configurations, the sessions, and the routines set up in the workspace's channels. It can't be undone, so pairing again doesn't bring the data back. Revoking is the fix when a workspace is paired to the wrong organization, and an Owner in that organization performs it, so confirm that the pairing really is wrong before going ahead.